Decoding a sample token from his trivia-night question generator, a developer sees `"ver": "2.0"` and an issuer ending in `/v2.0`. The Claude Console's setup wizard, meanwhile, has v1 preselected, and he wonders whether to trust it.

He should change it. When Workload Identity Federation is set up through **Connect workload** and the **Microsoft Entra** tile, the **Token issuer** selector starts on v1, a default that serves tenants whose existing registrations emit v1.0 tokens. His Claude API audience app registration was created with `api.requestedAccessTokenVersion=2`, so it yields v2.0 tokens, and the right choice is **v2.0 (login.microsoftonline.com)**.

The selection matters because the registered `issuer_url` must equal the token's `iss` claim exactly. For v2.0 tokens that value is `https://login.microsoftonline.com/<TENANT_ID>/v2.0`.